**A dependency dropped in July 2023**

Trimming a package that was no longer needed was part of the Anthropic TypeScript SDK release dated 2023-07-19. The package removed from the SDK's dependencies was `qs`, and the version that removed it was 0.5.7. Someone comparing the SDK's dependency lists across early versions can attribute the disappearance of `qs` to that release.